**OAuth Client ID Metadata Document in MCP authorization**

The OAuth Client ID Metadata Document specification, IETF draft `draft-ietf-oauth-client-id-metadata-document-00`, defines client IDs that are URLs. Model Context Protocol (MCP) authorization builds on it. In MCP's OAuth flow for HTTP-based transports, an MCP client identifies itself either with a pre-registered ID or with such a metadata document. The document's `client_id` must be identical to its URL, including any trailing slash, and the redirect URI in the request must appear in its `redirect_uris`.